**One input you create, one you uncover**

Deploying an MCP tunnel (research preview on Claude Platform) with programmatic access skipped adds two inputs from different origins. You produce the first yourself: a CA certificate, generated by you and then registered on the tunnel. The Claude Console provides the second on the detail page, behind the eye icon beside **Token**. That value is the tunnel token, and it deserves the protection of any secret.